**Q: How do I grant tenant consent for Claude for Intune? A colleague tried and ended up on an empty page.**

An admin of your Microsoft Entra tenant opens the URL below, with `{organization}` replaced by your tenant ID or domain, and selects "Accept":

```
https://login.microsoftonline.com/{organization}/adminconsent?client_id=bb747f0e-002b-4882-9960-916fe00a2b90
```

A blank browser page after "Accept" is expected. To be sure the consent went through, check the Permissions page of "Claude for Intune (Public)" under Enterprise applications in the Microsoft Entra admin center. Claude for Intune, the managed version of Claude for iOS for Enterprise plan organizations using Microsoft Intune, needs this consent in every organization before employees can sign in.